**Q: I assume the Anthropic marketer who built ad tools with Claude Code already had some programming background. Is that right?**

No. Austin Lau, a growth marketer at Anthropic, had never written a line of code before Claude Code. When the product first launched, he had to Google how to open a terminal on his computer. He also didn't see why a marketer would use it, recalling his first reaction as "I have zero idea what this product is for." According to Anthropic's January 2026 article about him, what got him started was a guide that a colleague had posted in Anthropic's Slack workspace, explaining how to install Claude Code as a non-technical employee. He decided to follow it.